Four out of five feels close enough to a developer whose pub-quiz generator runs on Claude. The quizmaster who owns the product agreed with the automated grader on four trial rounds but thought the fifth, full of obscure dates, scored far too high.

For an eval of a Claude app, that one disagreement means the rubric, the criteria the grader applies, isn't ready. The grading method is ready only when the grader's scores line up with the owner's judgment. The review asks: "Would you have scored any of these differently?" It also asks whether something the owner cares about goes unmeasured, or something harmless gets penalized.

A yes on even one case sends the rubric back for iteration. The developer adds a criterion about questions a general audience could answer, shows a fresh batch of graded rounds, and repeats until the judgments match. The quizmaster then gives an explicit yes on the final version.